Volunteers who maintain a board game rules helper have two new messages from Anthropic, and both want something back. One volunteer proposes answering them the same way, but the right channel depends on the type of message.

Both are Safety Notices, read from `GET /v1/compliance/review/notices` in the Safety Cases API, which is in beta and belongs to the Compliance API. The `kind.type` field decides what to do:

- With `response_requested`, Anthropic is asking for a response. The team answers by responding to the Safety Case, the flagged case that Anthropic sent for review.
- With `question`, the answer goes through the organization's Anthropic account team, so someone contacts them.

Their triage script can branch on that field. It should also accept `warning` notices and any kind it doesn't recognize, because Anthropic can add others.